Whenever a radio broadcaster launches a show, a provisioning script sets up the team's mailing list and shared drive. Its author hoped to add a step that creates a matching Claude role and is looking for the create call.

No such call exists. Custom roles in a Claude Enterprise organization are defined in claude.ai organization settings (claude.ai/admin-settings) or provisioned by Anthropic, and the Admin API only reads them. Someone has to define the role in settings.

The script can still check whether the role is there. Custom-role reads accept the `read:members` scope and work with an organization-level key:

```python
client = anthropic.Anthropic()

roles = client.beta.organization.rbac_roles.list(limit=20)

for role in roles:
    print(f"{role.id}: {role.display_name}")
```

This Python call returns the catalog of the broadcaster's own organization only. Custom-role endpoints are not available to Claude Console organizations.